Enterprise Data Controls is one of two ways an organization gets access to customer-managed keys (CMEK) on Claude Platform, and an organization can apply for it. The other is Enterprise Frontier Safeguards (EFS), currently in beta. A CMEK is a key in the organization's own key management service that Anthropic encrypts data with, and access must be in place before the organization uses one. An organization seeking access without EFS can also contact its Anthropic account team.